New Relic, Dynatrace and Honeycomb are three of Anthropic's partner platforms for OpenTelemetry traces from the Claude API and the Anthropic SDK. New Relic is an intelligent observability platform. Dynatrace offers observability built for the age of AI. Honeycomb is an observability platform for the new shape of software. All three accept the OpenTelemetry Protocol (OTLP), which is what a platform needs to receive a trace, the full record of one request.